**My manager wants a dollar figure before I benchmark latency changes on our Claude API workload against our eval. Nothing has run yet, so where does the number come from?**

Start with the current Models Overview and Pricing documentation, then apply those prices to the token counts in your logs or code. Present the result as a range and label it an estimate.

The figure improves as you measure. Once the baseline run (your current setup, with no candidate change) is finished, price the baseline from its measured cost per request. As each stage of the search completes, re-price the plan from what that stage actually cost. Also tell your manager which limit binds, dollars or minutes, since the measuring budget is set in both money and time.